**`max_tokens` minimums for compaction (beta)**

`max_tokens` (Java, PHP: `maxTokens`; C#, Go: `MaxTokens`) needs a generous value on any Claude Opus 5.6 request that can trigger compaction, which is in beta. Claude Opus 5.6 writes long compaction summaries, and a small limit can cut one off or leave it out. Use 16,000 or more. When effort is `xhigh` or `max`, use 64,000 or more, as in these fields of a Messages API request:

```json
{
  "model": "claude-opus-5-6",
  "max_tokens": 64000,
  "output_config": { "effort": "xhigh" }
}
```